Truncated JSON from Claude structured outputs can appear even when the visible text seems small enough to fit. The token limit also covers thinking, which is on by default for many models, and it can cover output that never appears in the response. Budget roughly double the expected output, counting thinking, and send the request again. The setting to increase is `max_tokens`, written `maxTokens` in Java and PHP and `MaxTokens` in C# and Go.